**Isn't spending less on Claude always the same as accepting a less capable result?**

Only once your workload already sits on the cost-to-intelligence frontier, the curve where more of one has to be bought with the other. On the Claude Platform you pick the model, the effort level and the architecture per request, so a workload can be placed almost anywhere on that frontier.

Two groups of levers behave differently. Free wins, such as prompt caching and token hygiene, move a workload toward the frontier: the same quality at lower cost. Tradeoffs, such as model choice, effort, output caps and multimodel architectures, are the only ones that move it along the frontier, exchanging cost for intelligence.